**Q: I'm the channel manager for our engineering channel, so I assumed I could swap its environment myself. Why can't I?**

Channel managers can't change a channel's environment in Claude Tag (Claude in Slack). On the Enterprise plan that role covers the channel's default model, repositories, connections, and plugins, but the environment is left to Owners.

An environment is an organization-shared cloud environment that adds what the standard sandbox lacks. It is created once and then chosen on a scope, meaning a channel, a workspace, or the **Slack** page, which stands for your whole organization. Both steps, creating it and choosing it, require an Owner. Tell an Owner what the engineering channel needs and have them do both.